**Booking.com plugin for Claude: how many tools, and what are they called?**

One. The plugin's listing in the Claude marketplace on claude.com has a Tools section with a single entry:

```
accommodations_search
```

The listing describes the plugin as a way to search, compare and find a stay, such as a hotel or a home, by asking in Claude. No second tool appears alongside `accommodations_search`. The same listing carries a caution about tools in general: Anthropic does not control which tools developers make available, and it cannot verify that they will work as intended or that they won't change.